Working with a setting on a Zoom Phone site, as opposed to the site itself, calls for its own set of granular OAuth scopes. The endpoints to get, add, update and delete a site setting are matched, in that order, to these `:admin` scopes, and each also has a `:master` counterpart:

```
phone:read:site_setting:admin
phone:write:site_setting:admin
phone:update:site_setting:admin
phone:delete:site_setting:admin
```

These are the `site_setting` scopes in the Sites table of the Zoom plugin's granular scopes reference, found in Anthropic's knowledge-work-plugins repository.